How does a team's work change once it stops treating AI only as a task assistant and starts building a team of humans and agents? That transition is known as the move from single-player AI to multiplayer AI. Being able to explain the resulting changes is a skill that learners should have by the end of a Claude Academy course, "Building Effective Human Agent Teams (Beta)".